A 503 on every request through an Anthropic MCP tunnel is what follows, in the manual-credentials flow, when the tunnel agent is given no local target. That flow pushes no ingress rules from the server side, so the target has to be supplied on the command line as `--url http://localhost:8080`, the address where mcp-proxy listens. The full command is `tunnel --no-autoupdate run --url http://localhost:8080`. It belongs to the cloudflared service in the Compose file generated by the mcp-tunnels plugin's `/create-docker-mcp-tunnel` command.